A release manager at a small online shop waits a long time before every deploy, because the team's browser tests take so long to finish. She wants them to run faster without rewriting them, and she worries about how the suite will hold up as developers keep adding to it. The tests are written in Playwright.

Endform is a service aimed at this situation. Its listing in the Claude plugin marketplace says that Endform runs a team's existing Playwright suite in parallel, up to 10x faster. The suite she already has is the one that runs. The figure is Endform's claim in that listing, and "up to" makes it a maximum, so her own speedup could be smaller. The listing also says that Endform helps keep the suite healthy as it grows, which speaks to her second concern.